A student volunteer is writing a server that exposes a cycling club's ride schedule to AI assistants. She has invented her own check for incoming credentials, which confirms that the string is present and looks long enough, and she asks a mentor whether an agreed rulebook exists.

One does. The Model Context Protocol (MCP) authorization specification (2026-07-28) requires that an MCP server MUST follow the guidelines in OAuth 2.1 Section 5.2 to validate inbound tokens, meaning the access tokens that arrive with requests from MCP clients. Her home-made test gets replaced by validation written against those guidelines. MCP sets related requirements alongside it: validation MUST happen before the request is processed, and the server MUST accept only tokens specifically intended for itself, since accepting tokens issued for other resources can let an attacker gain unauthorized access.